**The prompt cache as a lookup table**

The cache used by prompt caching acts like a lookup table. Each entry maps a specific input message to the computational results that Claude produced for it. Those results come from preprocessing: tokenizing the prompt, creating embeddings for each token, and adding context based on surrounding text. With prompt caching in use for Claude on Amazon Bedrock, this work is stored in the cache when the request is processed instead of being discarded.